During online tutoring sessions, a moderator at Diego's company has to place late arrivals into groups already underway, notice when a group asks for help, and send one message to everybody. Diego, who develops the Windows app, needs to know which object supports these controls.

The answer in the Zoom Windows Meeting SDK is the Admin role, whose interface is `IBOAdmin`. The breakout rooms guide in the partner-built Zoom plugin, in Anthropic's knowledge-work-plugins repository, lists four capabilities for it: managing running breakout rooms, receiving help requests, assigning users and broadcasting.

Hosts and co-hosts both typically hold Admin. Diego's app gets the interface when this callback on its `IMeetingBOControllerEvent` listener fires:

```cpp
void onHasAdminRightsNotification(IBOAdmin* pAdminObj) override {
    m_boAdmin = pAdminObj;
}
```

Creating the rooms and configuring their settings belong to a different role, Creator.